**Scope of `"oversized_image": "error"`**

`"oversized_image": "error"`, placed in the `transformations` field of a Claude Messages image block, blocks resizing only. Padding, which never discards content, still happens, as do format conversion and orientation correction. The hard limits are separate rejections: 8,000 px on the longest side, plus a stricter per-image limit on many-image requests. The `oversized_image` setting never lets an image get past either one.